Anything able to write to a repository, including Claude, could add a shell command to that repository's git config. To avoid running such a command while creating a worktree, Claude Code leaves one kind of entry unexecuted, a change from versions before v2.1.247, which did run it. The skipped entries are filter drivers defined in the repository's own config, covering the Git LFS filter and every other filter driver set there.